If Claude Code keeps asking you for a Cloud gateway sign-in and you think your machine was never meant to use the Claude apps gateway, the change has to come from whoever administers the machine. The requirement lives in that machine's managed settings. Contact the administrator and request that two entries be taken out: `forceLoginMethod` and `forceLoginGatewayUrl`.